`variable "organization_id"` is the declaration that carries the required organization ID into the Anthropic Terraform provider (beta) on the Claude API. Nothing but the provider block can set `organization_id`, so the block references the variable.

```hcl
variable "organization_id" {
  type = string
}

provider "anthropic" {
  organization_id = var.organization_id
}
```

The variable gets its value, the organization's UUID, from the `TF_VAR_organization_id` environment variable.